**What the Auth tab shows (MCP Inspector TUI)**

The Auth tab (`a`) of the MCP Inspector TUI, the Inspector's terminal interface, displays the OAuth state of the selected HTTP or SSE server. It lists the access token's decoded claims: issuer, audience, subject, scopes, issued-at, and expiry relative to now. The token's signature is not verified. For an opaque token, it shows the `scope` and `expires_in` values from the token response instead. The fields are the same OAuth fields as in the web client's Connection Info. Until an authorization has happened, the tab says that there is no OAuth information yet.